Anthropic's identities have limited access to your customer-owned bucket in Enterprise Frontier Safeguards (in beta). Anthropic can read Safety Cases and your Safety Case Responses there, and on Amazon S3 it does so through the review role. Its identities can't read your Transcripts, the readable copies of prompts and responses. They also can't write or change your Safety Case Responses. These limits hold on both Amazon S3 and Google Cloud Storage.